# Life cycle of an `anthropic_beta_claude_tag_slack_workspace` resource

This timeline follows one Slack workspace through management by the Anthropic Terraform provider (`anthropics/anthropic`, public beta).

**Connection.** The organization connects the workspace, itself or through its Slack Enterprise Grid. The resource represents such a connected workspace, together with the settings it stores or, with `include_inherited`, the settings that apply in it.

**Before the first apply.** Importing the workspace and running a plan reveals what it already stores. Any stored setting that should survive is added to the `settings` argument.

**Routine changes.** The read-only `updated_at` attribute, the time Claude Tag's record of the workspace last changed, moves with every change to a setting. It can also move when something changes that no response holds, so a newer time is a cue to read the workspace again and does not prove that a setting changed. Attaching or detaching a Bundle does not by itself move it.

**Header changes.** The value `experimental-claude-tag-2026-10-21` is always sent in the `anthropic-beta` header, along with the provider's `betas`. The resource's optional `betas` argument, a List of String, adds more values. An edit to that list alone updates the resource in place. Should the API stop accepting a value, correct the list and run:

```
terraform apply -refresh=false
```

**Removal.** Destroying the resource drops it from the Terraform state and leaves the workspace unchanged in the API. To clear the workspace's settings, apply `settings = {}` first and remove the resource afterwards.